**Q: Can sessions in Claude Managed Agents be given a readable label from Java? While I'm at it, which other builder calls go with it?**

Yes, `.title(...)` on `SessionCreateParams.builder()` sets the session title. Three other calls appear beside it in a minimal setup: `.agent(...)` takes the reference to an existing agent, `.environmentId(...)` takes the environment's ID, and `.asyncTools(...)` turns on async tools. Build the params and pass them to `client.beta().sessions().create(...)`:

```java
var session = client.beta().sessions().create(SessionCreateParams.builder()
    .agent(agent.id())
    .environmentId(environment.id())
    .asyncTools(BetaManagedAgentsSessionAsyncToolsEnabledParams.builder().build())
    .title("Auth module review")
    .build());
```

In this snippet, `agent` and `environment` are the objects returned by `client.beta().agents().create(...)` and `client.beta().environments().create(...)`. The agent must exist before the session is created.